A webhook receiver may live inside an mTLS-only mesh, behind an API gateway that insists on `Authorization: Bearer`, or at a cloud endpoint that requires a platform-issued identity token. Such infrastructure authenticates before it routes, while the HMAC signature on an MCP event delivery is verified later, by application code. SEP-3415, the Final proposal for the MCP Events extension (created 2026-10-05), handles this with an intermediary that is public toward the MCP server, terminates HMAC, and then authenticates afresh to downstream services using the internal network's own mechanism. That intermediary is a forward proxy under the tenant's control, and the callback URL points at it.